`peer-video-state-change` is a Video-category event of the Zoom Video SDK for Web that fires when a remote participant's video starts or stops. The Zoom plugin's event-handling guide warns that it concerns remote video only and not the local user's own video. Its payload holds an `action`, `'Start'` or `'Stop'`, and the `userId` of the participant.

```javascript
client.on('peer-video-state-change', async (payload) => {
  const { action, userId } = payload;
  if (action === 'Start') {
    const element = await stream.attachVideo(userId, VideoQuality.Video_360P);
    document.getElementById(`video-${userId}`)?.appendChild(element);
  } else if (action === 'Stop') {
    await stream.detachVideo(userId);
  }
});
```